**The MCP connector and the Claude Fable 5.2 prefix check**

The MCP connector interacts with the prefix check, the per-request test for mid-conversation edits, differently depending on which model produced the thinking blocks. With Claude Fable 5.2 blocks, a server tool list that differs between requests is an edit. With Claude Fable 5.1 or Claude Opus 5.5 blocks, it is not. If a server's tool list isn't pinned, run the prefix check failure test against `claude-fable-5-2` in addition to the model currently in use.